To watch the claude-quickstarts pull request review crew handle a second push to a pull request it has already reviewed, reuse the folder that the first `python demo.py` run named. That folder records each finding, along with the reason it held up or didn't, in a file called `report.json`. A setup such as `cheap` or `thorough` can be chosen with `--setup` on the first run and on the follow-up alike. The follow-up uses the `--later` option:

```bash
python demo.py --later FOLDER
```